A data engineer at a publishing house already loads Cowork usage per employee into a warehouse table. Editors have since started doing that kind of work from inside claude.ai chat, and he needs to know where it shows up and whether his schema still fits.

List User Activity (`GET /v1/organizations/analytics/users`, for Claude Enterprise organizations with a `read:analytics` key) puts it in `chat_cowork_unified_metrics.sessions`, of type `AnalyticsChatCoworkUnifiedSessionsMetrics`. This object holds Cowork session activity recorded while members had Chat and Cowork unified turned on, the mode that brings Cowork's features into claude.ai chat. Every field in it is the same measure as the identically named field in `cowork_metrics`, so `sessions.action_count` corresponds to `cowork_metrics.action_count`, and his column definitions carry over. His loader should tolerate a missing `chat_cowork_unified_metrics`, because it is omitted where the mode is not available.